**Q: I've been mapping how the Claude for Manufacturing skills hand off to each other. I have data-consolidate sitting in the middle of the quoting flow and at the very start of the morning reporting flow. Is that right?**

That matches. The data-consolidate skill, which joins plant exports and connector data into one dataset, holds a place in two of the plugin's skill chains. In Chain 1, "RFQ to quote," it is step 2, coming after `customer-inquiry-intake` and before `quote-build`. In Chain 3, "Morning plant pulse," it is step 1 and feeds `daily-production-report`.